**Claude made me a skill, and I suspect it's longer than it needs to be. How do I see what's in it and cut it down?**

Do it in the chat where the skill, a folder of written instructions for Claude, is being made. Start by asking to see the file: "Show me the markdown instructions you wrote as they would appear if I opened the file." Markdown is the simple text format the instructions use. Next, give feedback, such as "Is all of this really necessary? What if we only kept the first rule and nothing else?" Once you like the result, say "Great, create the skill." If an earlier version was already saved, Claude should replace it with the revised one.